Only two targets can run the merchant agent's analysis in a hosted sandbox in Claude Commerce Agents: the Anthropic API and Foundry deployments hosted on Anthropic. The support matrix says "No" for Vertex AI, Bedrock, and in-house gateways. The limit follows from where the `code_execution_20260120` server tool is served. In a merchant deployment with `enable_analysis` on, the setting that mounts that tool is `analysis_use_code_execution`.